**Searching the toolset options for something like max concurrency and finding nothing. How do I let Claude's desktop calls run simultaneously?**

You can't, and no option is hidden anywhere. In the beta browser and computer toolsets of the Python and TypeScript SDKs, calls on one toolset run one at a time, and that behavior can't be turned off. If a turn contains four `computer` calls, your driver gets them in sequence, and the same is true of `browser` calls. The tool runner's `run_tools_eagerly` setting (`runToolsEagerly` in TypeScript) addresses something else: it lets a call start before the response ends. It doesn't make calls within a toolset overlap.